Audio-tour scripts at a natural history museum come from a pipeline with two stages: claude-haiku-5-5 tags exhibit records, and claude-fable-5-1 drafts the narration. The pipeline's maintainer tracks runs in a spreadsheet and would like each request to appear in the museum's monitoring tool instead.

OpenTelemetry tracing in the Anthropic SDK supports both models. It is stable, and it emits a span, a record of one unit of work, for each request the SDK sends. The supported Fable, Mythos and Haiku models are:

- **Fable:** claude-fable-5-2, claude-fable-5-1 and claude-fable-5
- **Mythos:** claude-mythos-5-2, claude-mythos-5-1, claude-mythos-5 and claude-mythos-preview
- **Haiku:** claude-haiku-5-5 and claude-haiku-4-5-20251001

Certain Opus and Sonnet models are also supported. To begin, the maintainer installs the latest Anthropic SDK and registers an OpenTelemetry tracer provider before the first call to trace. The pipeline's exporter then sends the spans to the observability platform.